A Claude Code user may want answers that reflect what is actually going on in their Dynatrace environment and go beyond a summary of documentation. They may also want to get those answers by asking in ordinary, plain language. The Claude marketplace listing for the Dynatrace plugin claims that the plugin provides both of these things.